A day spa owner, Renee, has glossy photos on her homepage and a printed starting price on her pricing page. When she reads a summary of her business, she wants to know which parts came from her pages and which are someone's impression.

The smb-onboard skill in Anthropic's Small Business plugin draws that line in its website-research reference: "Do not infer anything the site doesn't actually say." Its example fits her case. "Looks premium" judged from a photo is a guess, while "prices start at USD 200" printed on a pricing page is a fact. Claude is told to keep guesses and facts separate in what it shows back to the owner, and to say when something is inferred rather than read. Renee's printed price counts as read; an impression from her photos does not.